**Q: If I fork the long-horizon coding agent demo and bump its dependencies, which upgrade should worry me most?**

The ONBOARDING.md guide of Anthropic's riv2025-long-horizon-coding-agent-demo repository singles out `claude-agent-sdk`, the package that runs the project's core agent loop and tool invocation. It says this package's version is the one most likely to cause breaking changes, and its stated reason is that the SDK is "still early-stage software". The guide's advice is to check for breaking API changes before upgrading. The project requires version `>=0.1.6`. The repository was built for the AWS re:Invent 2025 demo and is archived, so it will receive no further updates or bug fixes.